**How to work through a task with Junie, JetBrains' coding agent**

Junie is the coding agent that JetBrains launched in January 2025. It works inside JetBrains IDEs (integrated development environments) as a collaborator on a project, is designed for tasks of any complexity, and can explore the whole project, propose solutions, and run and test code. Anthropic's customer case study on JetBrains describes a four-step workflow that balances the agent's autonomy with the developer's control.

1. **Assign the task.** Delegate a piece of coding work, which can range from a simple change to a complex feature.
2. **Let Junie explore the project.** The agent analyzes the codebase to understand the project's context.
3. **Review the proposed solution.** Junie presents a plan for your review before it makes changes.
4. **Let Junie execute and test.** It implements the code, tests it, and adjusts it if needed.

For step 1, the case study points to three kinds of work. On a new project, Junie can generate initial scaffolding, which can help minimize "blank page syndrome," the fear of not knowing where to begin. On routine tasks, it automates repetitive work across multiple files. In testing, it automatically writes, runs and corrects tests.

JetBrains treats model selection as its own responsibility. Junie uses multiple AI models, and JetBrains depends on Claude for complex coding challenges. Andrew Zakonov, a product leader of Junie, said: "Our philosophy is simple: it's our job—not developers—to determine which model performs better for a task." He credited a data-driven approach with constant testing and benchmarking for Junie's model choices.